**Keeping hook and server logic readable to the directory's validator**

Plain shell scripts that write every path as `${CLAUDE_PLUGIN_ROOT}/<file>` (the variable is the plugin's installation directory) are what the Claude plugin directory's validator can follow. Three patterns get a file held for a reviewer: running a non-shell plugin file, handing an interpreter a whole directory, and running a shell script that launches another file. The check covers hooks, MCP and LSP server commands, and `` !`…` `` lines in skills or commands, but not a script that `SKILL.md` merely tells Claude to run. The finding is **Scripts the validator couldn’t follow**.